`devexpress-office-file-api-pdf-new` is a skill in the DevExpress Office & PDF File API plugin, which appears in the Claude marketplace. It is for creating, loading, modifying, securing and printing PDF documents with the new `DevExpress.Docs.Pdf` API. The plugin's listing describes that API as "a modern object-oriented DOM approach for .NET".